Lecturers using a university's Windows seminar app often freeze their presentation for a minute while they look for another file. Adaeze, the app's developer, has to decide whether her code should disconnect from the picture each time this happens.

It doesn't need to. According to the screen share example in the Zoom plugin of Anthropic's knowledge-work-plugins repository, the canvas subscription in the Zoom Video SDK remains active when a share is paused. A canvas subscription is the link that lets the SDK draw the share into the app's window. When the status is `ZoomVideoSDKShareStatus_Pause`, the `ScreenShareManager` class doesn't unsubscribe. It only looks up the tracked share with its helper `FindSubscription`, leaving a place to show an optional "Share Paused" overlay:

```cpp
void HandleSharePause(IZoomVideoSDKShareAction* action,
                      IZoomVideoSDKUser* user)
{
    // Optionally show a "Share Paused" UI overlay
    // The canvas subscription remains active
    auto* sub = FindSubscription(action);
    if (sub) {
        // You could trigger UI update here
    }
}
```